**Unlisted hosts count as your own server**

Claude Desktop on 3P keeps a list of public hosts and regards any host outside it as your organization's server, even when that host is actually public. A git or `url` plugin marketplace there can install automatically with no fixed version. The same holds for a private git repository fetched with a `"userGit"` or `"credentialHelper"` credential. When outsiders can publish to the host, fix the version anyway with a pin, which is a full commit SHA in `ref` for git or `manifestSha256` for a `url` marketplace.